When the work concerns a single company, the commands to use are `/one-pager [company]`, `/cim [company]`, `/teaser [company]`, and `/buyer-list [company]`. When it concerns a deal, they are `/merger-model [deal]` and `/process-letter [deal]`. A seventh, `/deal-tracker`, is typed without an argument. This is the complete slash command set of the Investment Banking Plugin, which Anthropic publishes on GitHub in anthropics/financial-services.